An equity analyst has to estimate what a software company is worth today from the cash it may produce in the future. He is unsure how fast it will grow and how to value the years beyond his forecast.

The `creating-financial-models` skill, a custom skill for Claude in Anthropic's claude-cookbooks repository, covers this with its discounted cash flow (DCF) capability. It builds complete DCF models with multiple growth scenarios, so the analyst does not have to commit to one growth path. It determines the weighted average cost of capital (WACC). For the years past the forecast it calculates a terminal value, using both the perpetuity growth method and the exit multiple method. It then generates enterprise and equity valuations.

The skill's own example request reads: "Build a DCF model for this technology company using the attached financials".